**Q: Does the parallel-calls reminder for Claude Fable 5.1 go in once at the start of the session, or before the tool results, or after them?**

After them, and on every round. Whenever your agent loop returns tool results to Claude Fable 5.1, append the user message with those results first, then add the reminder directly behind it as a turn-scoped system message: a `role: "system"` entry with `clear_at: "next_user_message"`. In Python, with `tool_results` holding your `tool_result` blocks:

```python
BATCH_NUDGE = (
    "First privately list what you need next; then request every item "
    "that doesn't depend on another's result in this one response."
)
messages.append({"role": "user", "content": tool_results})
messages.append(
    {"role": "system", "content": BATCH_NUDGE, "clear_at": "next_user_message"}
)
```

That order keeps the nudge at the end of the current request. Turn-scoped system messages are in beta and need the `mid-conversation-system-clear-at-2026-08-21` header.